A freelance developer has cloned an example project and opened its testing folder. Out of habit, she is about to run the setup command that she would use to start a new test project, and she pauses to check whether it is needed here.

For the Retrieval Augmented Generation (RAG) cookbook in Anthropic's claude-cookbooks repository, it is not. The cookbook evaluates its RAG system with the Promptfoo tool, and its evaluation README says that this command does not need to be run for the example:

```
npx promptfoo@latest init
```

The reason that the README gives is that an initialized `promptfooconfig.yaml` file is already in the `evaluation` directory. The developer can skip initialization, define the `ANTHROPIC_API_KEY` and `VOYAGE_API_KEY` environment variables, and run an evaluation from that directory.